**Can CI catch a broken Claude prompt cache, or does someone have to eyeball it?**

CI can catch it. Write an integration test that sends the same Claude API request twice and asserts that the second response read tokens from the prompt cache. In Python, with `build_request` and `send` standing for your own prompt-assembly and request functions:

```python
def test_prompt_cache_hits():
    request = build_request()
    send(request)
    response = send(request)
    assert response.usage.cache_read_input_tokens > 0
```

The first call writes the cache entry and the second should be served from it. The alternative is ongoing monitoring of the `usage` fields in production. Either one beats a single manual look, because caching failures produce no error: requests succeed, costs rise, and a later change to prompt assembly can undo what you verified by hand.